Given the send time of one request, a developer of a knitting pattern assistant tries to calculate the moment its encrypted record will vanish from the company's Amazon S3 bucket. Adding 28 days to the timestamp doesn't give a reliable answer.

The record is Sealed Safety Data, the encrypted prompts, responses, and model reasoning that Enterprise Frontier Safeguards (EFS, in beta) stores in customer-owned storage. On Claude Platform with an Amazon S3 bucket, Anthropic deletes whole objects, and it does so once everything in an object is past the retention period of up to 28 days after the request is sent. If any content in an object is still inside that period, the condition for deleting the object isn't met yet. Old versions and some objects also stay longer, so one request's timestamp can't pin down a deletion time.